Accountants using a bookkeeping cleanup tool want to hear the plan before Claude Opus 5.5 opens any ledger, and a wrap-up when it finishes. The developer has considered hard-coding a "Starting work" banner.

Progress updates cover this. They are short notes that Claude writes around its tool calls for the person watching, and the system prompt is the place to say when they should come, for example ahead of the first call and at the end. Displaying them is in beta on the Messages API. With the Python SDK, these arguments go to `client.beta.messages.create`:

```python
thinking={"type": "adaptive", "display": "updates"},
betas=["thinking-display-updates-2026-08-18"],
system="Before your first tool call, say what you plan to check. At the end, say what you found.",
```

The app shows each thinking block that has text. Claude can still skip an update or put a short remark in a text block, so the app handles both.